**Worked example: measuring Claude's parallel tool use in Python**

Parallel tool use means that Claude returns several `tool_use` blocks in one response. To verify it with the Anthropic Python SDK, keep the Message objects that `client.messages.create` returns during a run and analyze them afterward.

```python
messages = []  # Message objects returned by client.messages.create across your run

tool_call_messages = [
    msg for msg in messages if any(block.type == "tool_use" for block in msg.content)
]
total_tool_calls = sum(
    len([block for block in msg.content if block.type == "tool_use"])
    for msg in tool_call_messages
)
avg_tools_per_message = (
    total_tool_calls / len(tool_call_messages) if tool_call_messages else 0.0
)
print(f"Average tools per message: {avg_tools_per_message}")
```

The first expression filters out text-only replies, so they do not dilute the result. The second adds up tool calls over the remaining messages. The third divides, falling back to 0.0 when no message called a tool.

Suppose a run produced four responses holding 3, 1, 2 and 0 `tool_use` blocks. Three messages qualify, the total is 6, and the average is 2.0. That exceeds 1.0, the level a run should pass when parallel calls are working.

Had the output been 1.0, one setting to inspect is `tool_choice`. The Messages API enables parallel tool use by default, and it is switched off by placing `disable_parallel_tool_use: true` inside the `tool_choice` object, as in `tool_choice={"type": "auto", "disable_parallel_tool_use": True}`. A leftover flag of that kind limits Claude to at most one call per response. Managed Agents differs on this point: parallel tool use there is always on.